`fromArray()` on a `StructuredOutputModel` class such as `Person` is how the Anthropic PHP SDK gets a typed object from a streamed Claude API response. It is needed because `parsedOutput()` is `null` on any message built by `MessageAccumulator`, the class that assembles stream events into a final message. The text block's JSON is decoded to an array and passed in; `$block` is the message's text block.

```php
$person = Person::fromArray(json_decode($block->text, true));
```